Terms in a Data Processing Agreement that go beyond the playbook's fallback positions get routed per the escalation table, because deciding whether to accept them is not Claude's task in this workflow. A Transfer Impact Assessment is handled in a similar way: the need for one is flagged, but the assessment itself is not performed. Both boundaries are declared by the `dpa-review` skill, part of the privacy-legal plugin in Anthropic's claude-for-legal repository.